Redeploying the old release, one of the two ways to roll back self-hosted Claude Managed Agents, involves an outage. Stop your clients, let running sessions finish if they can, and then stop any workers that you started yourself. When the old release is 0.16.x or earlier, copy the files that you need at this point. Sessions can lose them when that release starts, and recovery is possible only on Docker Compose.